Virale is the AI content agent made by ChatPlace, a growth platform for Instagram creators that runs on Claude. Anthropic's ChatPlace case study states that the company's users doubled in the two months after Virale launched. That 2x growth included reactivated users, meaning people who had previously churned (stopped using the product) because of content creation friction.